**Glossary of Claude Code slash commands added or changed from 1.0.86 to 2.0.8**

A slash command is an instruction to Claude Code that begins with `/`. The entries below give each command's purpose and the release behind it.

**`/context`** helps users self-serve when debugging context issues. It arrived in 1.0.86, reached Bedrock and Vertex in 1.0.126, and had its count of thinking blocks corrected in 2.0.8.

**`/doctor`** began checking permission rule syntax and proposing corrections in 1.0.97. One example of such a rule is `Bash(python:*)`, which has matched `python script.py > output.txt` since 1.0.123 added support for output redirections. Edits to settings files have needed no restart since 1.0.90.

**`/memory`** has allowed direct editing of all imported memory files since 1.0.94.

**`/model`** started validating the model names it is given in 1.0.111.

**`/rewind`** takes a conversation back in order to undo code changes. It was part of 2.0.0, the release that also delivered a new native VS Code extension and refreshed the look of the whole app.

**`/todos`** prints the current todo items. It came in 1.0.94, alongside support for Vertex global endpoints on supported models.

**`/usage`** displays plan limits and also dates from 2.0.0.

**SlashCommand** is a tool rather than a command. Added in 1.0.123, it enables Claude to invoke a user's slash commands. The same release sent `--debug` logs to a file, which made tailing and filtering them easy.